Leila is designing the last step of sign-in on an authorization server that Model Context Protocol (MCP) clients use. Her draft always sends the browser onward at once, whatever the destination. She asks what to do when the server has no reason to trust that address.

The MCP authorization specification (version 2026-07-28) answers at three levels. Authorization servers MUST take precautions to prevent redirecting user agents, such as browsers, to untrusted URIs, following the suggestions in OAuth 2.1 Section 7.12.2. They SHOULD redirect automatically only if they trust the redirection URI. When the URI is not trusted, they MAY inform the user and rely on the user to make the correct decision.

Leila keeps the automatic redirect for trusted URIs only. For the rest, she takes the optional route and shows a notice that lets the user decide whether to continue.